**Who the workload is, and where its keys are published**

Two separate questions come up when a SPIRE workload federates with the Claude API. One concerns the namespace of its identity: a token's `sub` claim is a SPIFFE ID scoped to something like `spiffe://prod.example.com`. The other concerns key retrieval: Anthropic fetches signing keys from an issuer URL such as `https://oidc-discovery.prod.example.com`. The two hostnames are allowed to differ. SPIRE Server answers the first with `trust_domain = "prod.example.com"` and the second with `jwt_issuer`.